# Worked example: `CrashLoopBackOff` on a Claude Code self-hosted runner pod

An operator runs Claude Code self-hosted runners, which serve cloud sessions inside the company network, as a Kubernetes Deployment named `claude-runner` in the `claude-runners` namespace. Self-hosted environments are in public beta on Team and Enterprise plans. One morning a pod shows `CrashLoopBackOff`.

The status doesn't settle the question. By default the kubelet waits longer on each restart, up to a ceiling, and a runner that drains often can show this status too. The operator therefore reads the last run's output:

```bash
kubectl logs --previous -n claude-runners deploy/claude-runner
```

This command covers one pod of the Deployment. For another pod's last run, the operator names that pod in place of `deploy/claude-runner`.

The output leads to one of these readings.

**The runner ended its work.** It finished its sessions and drained, reached its retire time, or was told to stop. That is a normal exit, and the restart is wanted because it restores the environment's capacity. An on-demand runner would be different: it must not be restarted.

**The runner exited right after starting, with a `[runner:fatal]` line near the end.** This is how the runner reports most causes of a failed start, and the line says why it stopped.

**A line near the end begins with `error:`.** The runner uses this form for some causes, including flags it can't parse, an environment secret it can't read, and a base directory it can't create or write to. The line after it points to `--help`.

**The output stops with neither line.** A runner that the host kills prints neither, so the operator checks whether the host or the orchestrator stopped the process, for example for exceeding a memory limit.